**Q: I'm new to `claude agents`. I can see my sessions as rows, but which keys actually get me into one?**

In Claude Code's agent view, `Enter` or `→` attaches to the selected session, which means entering its full conversation. For a lighter look, `Space` opens or closes the session's peek panel, where you can check on it and reply without attaching. `Alt+1` through `Alt+9` attach to session 1–9 in the focused session's directory.

To start a task and enter it in one step, `Ctrl+Enter` dispatches and attaches immediately, but only in some terminals. Press `?` to see shortcuts in context; if that overlay lists `ctrl+enter to start and open`, your terminal supports it. Agent view is in research preview, and its shortcuts may change.